**Q: My error handling for the Claude Messages API only checks HTTP status. I assumed a failed web search would raise a 4xx or 5xx, but my logs show nothing. Why?**

Errors that the web search tool hits while running, such as a rate limit, don't change the status code: the API still answers 200. The failure is reported in the body, in the `web_search_tool_result` block:

```json
{
  "type": "web_search_tool_result",
  "tool_use_id": "srvtoolu_a93jad",
  "content": {
    "type": "web_search_tool_result_error",
    "error_code": "max_uses_exceeded"
  }
}
```

Note the shape change. A successful search puts a list of results in `content`, while a failed one puts a single error object there. Check which shape you received before iterating, and log `error_code` when the type is `web_search_tool_result_error`.